**Python scripts dropped from the Sentry example**

YAML definitions and a shell script now handle setup for Sentry × Claude Managed Agents in the claude-quickstarts repository, and three Python files did not come along in the move from claude-cookbooks. Someone who set up the earlier version and searches the new folder for those files will not find them. The removed scripts are:

```
setup_agent.py
update_agent.py
agent_config.py
```

Setup now goes through `./agents/setup.sh` and the files in `agents/sentry-triage/`.